# A Note to a New Teammate on What a Session Keeps

Welcome aboard. Our agents run on Claude Managed Agents, and the word "state" covers several separate things there.

Start with the container. In a cloud environment, every session receives an isolated Linux container of its own. This is the sandbox, and it is where `bash` and the file tools do their work, within the limits of environment networking, the tool set, and permission policies. Filesystem state does not carry between sessions, so do not write one session's logic around a file that another session created. A memory store is different: sessions that attach the same one share it.

The agent loop is elsewhere. It lives on Anthropic's servers by design, and the tool set, permission policies, and budget we set are what bound it.

Session history sits outside the sandbox as well. A session is a stateful resource, and its transcript persists on Anthropic's servers until someone deletes the session. The workspace's API keys, the Claude Console's Developer and Admin roles, and session deletion are the limits on that history.

You should also know the product's status. Managed Agents is a beta on the Claude API, Amazon Bedrock, Claude Platform on AWS, and Claude Models on Google Cloud (Anthropic managed), under the beta header `managed-agents-2026-04-01`. It does not qualify for zero data retention (ZDR), apart from self-hosted Managed Agents under Legacy ZDR.